# Timeline of a Zoom App Session, from Startup to Immersive Mode

This sequence traces the Zoom Apps SDK calls in an app that authorizes its user and then draws a custom layout. The calls are those described by the zoom-apps-sdk skill in the partner-built Zoom plugin from Anthropic's knowledge-work-plugins repository.

**Stage 1: configure.** The app awaits `zoomSdk.config({ capabilities: [...], version: '0.16' })`, the starting point of every Zoom App, with each API it will use listed in `capabilities`. It receives `runningContext`, `clientVersion` and `unsupportedApis`, the APIs that the user's client version does not support.

**Stage 2: request authorization.** In-Client OAuth avoids a browser redirect, which is why the skill rates it the best user experience for authorization. The app obtains `codeChallenge` and `state` from its backend and calls `zoomSdk.authorize({ codeChallenge, state })`.

**Stage 3: exchange the code.** A listener registered with `zoomSdk.addEventListener('onAuthorized', ...)` receives `code` and `state`, and the app sends both to its backend, which trades them for a token.

**Stage 4: enter immersive mode.** The Layers API, used for immersive video layouts and camera overlays, begins with `zoomSdk.runRenderingContext({ view: 'immersive' })`. Gallery view is replaced.

**Stage 5: draw.** `zoomSdk.drawParticipant()` positions a video feed from `participantUUID`, `x`, `y`, `width`, `height` and `zIndex`. `zoomSdk.drawImage()` adds an overlay from `imageData`, such as `canvas.toDataURL()`, using the same position, size and `zIndex` fields.

**Stage 6: exit.** Calling `zoomSdk.closeRenderingContext()` ends immersive mode.